Before cloning a sample chat app onto a lab laptop, a teaching assistant wants to know whether the installed runtime and packages are recent enough, since the machine hasn't been updated in a while. For the assistant-ui × Claude Managed Agents quickstart in anthropics/claude-quickstarts, three minimums apply:

- Node 22+
- `@anthropic-ai/sdk` 1.0 or later
- `@assistant-ui/react` 0.14.27 or later

The third requirement has a stated reason. The quickstart needs that assistant-ui version for the `defineToolkit`/`Tools` API and for approvals on `useExternalStoreRuntime`. Approvals matter because the app, a Next.js spreadsheet analyst, asks the user to approve each shell command inline before it runs. The teaching assistant compares the laptop's Node version and the two package versions against these numbers and upgrades anything older.